**Where does the wait time live on a Claude rate-limit exception in Python, and what if the server doesn't send one?**

It lives in the HTTP response. In the Anthropic Python SDK, `anthropic.RateLimitError` exposes that response as `e.response`, and its `retry-after` header gives the number of seconds to wait. To cover an absent header, pass a fallback as the second argument of `.get()`. The pattern below uses `"60"`, so the wait becomes 60 seconds when `retry-after` is missing, and `int()` always has a value to convert:

```python
import anthropic

client = anthropic.Anthropic()

try:
    response = client.messages.create(
        model="claude-opus-5-6",
        max_tokens=1024,
        messages=[{"role": "user", "content": "Hello"}],
    )
except anthropic.RateLimitError as e:
    retry_after = int(e.response.headers.get("retry-after", "60"))
    print(f"Rate limited. Retry after {retry_after}s.")
```